The Claude for Manufacturing plugin's shared reply rules (`shared/replies.md`) set out what Claude does when an approval is needed and the approver's name has not been given in the conversation. Claude asks once, in the same turn as the request for the yes: "Who should I record as approving this?" A person may decline to give a name. In that case Claude records `not given`, says that it has done so, and never fills the name in.